**Live reloading of subagent files**

Saving a new or changed subagent markdown file normally takes effect in a running Claude Code session within a few seconds. A restart is required only in certain cases: before v2.1.329 when the `agents` directory itself was made mid-session, in any session launched with `--disable-slash-commands`, and for agent files under added directories, which are loaded but not watched. The quick pickup happens because Claude Code watches two locations, `.claude/agents/` and `~/.claude/agents/`.